An on-call engineer at a subtitle-translation startup has been told to stop the shared server credential from charging customers, and he can't find the control.

For Linked billing (Claude Platform OAuth, currently a Beta Service), he opens the app's **Client authentication** tab in the Claude Console. Under the operator service account, he turns on **Disable operator-only tokenless authentication** and confirms in the dialog box. Afterward, only a customer's own access token can bill that customer.

The Console's own check is narrow. It looks only for `billing:attribution`, `offline_access`, and a default workspace on the app. Two checks are left to him before he flips the switch:

* The token store holds a refresh token for every linked customer.
* Requests made with those customers' access tokens work.